**Q: Our customer has an existing bucket and sent me its name. Is that enough to register it for EFS?**

It isn't. Registering a customer's own bucket for Enterprise Frontier Safeguards (EFS) on Claude Platform calls for a new bucket name, plus the bucket's region and the identifiers of the customer's cloud account. Which identifiers you collect depends on the storage provider:

- **Amazon S3:** the customer's AWS account ID.
- **Google Cloud Storage:** both the Google Cloud project number and the project ID.

Go back to the customer and ask for a new name, the region, and the matching account details. You register the bucket with those values, and the customer creates it.